An office manager at a small packaging supplier, who also volunteers for a local charity's fundraising, checks every contract and grant listing each morning and mostly finds nothing new. She wants a schedule that wastes less time.

The grant-rfp-writer skill in Anthropic's Small Business plugin sets three rhythms in its reference file `opportunity_sources.md`. High-volume commodity feeds like DIBBS, the Defense Logistics Agency bid board, get a daily check because speed is the entire advantage there. Grants and most contracting get a weekly check, since grant cycles are slow and a daily check finds nothing most days.

Agency forecasts get a quarterly review. The file says forecasts are how a small organization gets ahead of a solicitation instead of scrambling after it, and that quarterly is enough to catch them. Under this schedule, only her high-volume commodity feeds need a morning visit.